Three people at a consultancy have touched the Claude Office add-in's configuration. One set `gcp_region` in the manifest, another wrote a different region on a consultant's directory account, and a third runs a server that hands the add-in config for each user. The operations lead wants to know which region that consultant actually gets.

The `update-user-attrs` command of the `claude-for-msft-365-install` plugin states the order. Per-user extension attributes, the values written on an Entra user, override manifest params. A response from a bootstrap endpoint, the hosted service that supplies dynamic config, overrides both. If the bootstrap response includes a region, the consultant gets that one; otherwise the attribute on the account beats the manifest, provided the manifest has `entra_sso=1` so that attributes are read.

One limit matters when choosing where to put a value: every extension attribute value is 256 characters at most.